Anthropic's "Skills explained" guide lists four situations in which to choose the Model Context Protocol (MCP), the open standard for connecting AI assistants to external systems. The first is accessing external data in Google Drive, Slack, GitHub or databases. The second is using business tools such as CRM systems and project management platforms. The third is connecting to development environments, including local files, IDEs and version control. The fourth is integrating with custom systems, meaning proprietary tools and data sources.